**The 5-Minute Final Review**

The "5-Minute Final Review" is a quick pre-delivery check defined by the earnings-analysis skill in Anthropic's anthropics/financial-services repository. It is run before an earnings update is sent to the user and has eight items, in this order: Page 1, Numbers, Citations, Estimates, Charts, Length, Hyperlinks and Timeliness. If all of the items check out, the report is ready for delivery.